**Q: In the Intuition Pumps workflow, doesn't Claude give my idea a single score out of 10 before the brainstorming begins?**

No. The rating comes from you, and it uses two scales of 1-5. During Phase 1 of the workflow, the scientific-problem-selection skill in Anthropic's Bio-Research plugin has Claude ask how you would rate your current idea. One scale is likelihood of success, running from 1 (very risky) to 5 (highly feasible). The other is potential impact, running from 1 (incremental) to 5 (transformative). Phase 2 follows, in which the skill directs Claude to guide you through the intuition pumps, its systematic idea-generating prompts, that are relevant to the answers you gave.